A game developer wants to see whether replacing her physics loop outright beats patching it, but she keeps choosing the timid option because undoing a failed rewrite by hand sounds miserable.

In a local terminal session of Claude Code, the rewind menu makes the bolder attempt low-risk. She opens it with `/rewind`, or by pressing `Esc` twice on an empty prompt, and rolls the code, the conversation, or both back to an earlier prompt.

The checkpoints behind the menu have limits. They cover the files that Claude edited with its own file tools in the main conversation. A file that only a Bash command touched, such as one changed by an asset conversion script, isn't restored. Checkpoints work alongside git rather than replacing it, so she should keep using git for the project as usual.